**I've got a Figma file and no code. If I start with Vercel's v0, am I stuck using v0 for the rest of the project?**

No, you can switch. Vercel's Claude Marketplace listing says that once v0 has produced your app, you can continue building with either v0 or Claude. Your Figma file is also a valid starting point, since v0 accepts three kinds of input: a prompt, a screenshot, or a Figma file. What comes out is a working Next.js web app. In your case, you would give v0 the Figma file, get the Next.js app, and then choose whether v0 or Claude takes the next round of changes.